A freelance translator named Hana has joined a small agency, and her manager asked her which file they should use to get the Claude app onto their Macs. She is used to dragging an icon into a folder, while the agency's part-time IT contractor talks about running an installer.

Both of them are describing a real option. Claude Desktop for macOS comes in two installation formats:

- `.pkg` is the standard macOS installer package.
- `.dmg` is a drag-and-drop installation.

Hana's habit matches the `.dmg`, and the contractor's matches the `.pkg`. If the agency is on a Team or Enterprise plan and the contractor wants to roll Claude Desktop out centrally, the `.pkg` is the format recommended for enterprise use, and it is the file that gets uploaded to a device management tool such as Jamf, Kandji or Microsoft Intune.